Every overnight failure at a car wash chain pages the same engineer with the same text: "membership server problem." He wants the alert to say whether his agent was turned away or the other side was simply down.

His agent signs in with a workload authorization grant (WAG), a beta feature of Claude Managed Agents. Anthropic signs a grant, a short-lived JWT identifying the agent, and exchanges it for an access token. If this fails while the session is connecting to the MCP server, the session emits a `session.error` event whose error type separates the two cases:

| Error type | Meaning |
| --- | --- |
| `mcp_authentication_failed_error` | The grant or the token was refused |
| `mcp_connection_failed_error` | The token endpoint was unavailable |

He can route alerts on that type. In both cases the turn continues without the membership server's tools.